A car-rental company's Go exporter logs "consistent" whenever all pages of its Claude cost report carry the same refresh time. It logs that message on every run, even when the rows miss the total.

The test can't fail. In Usage and Cost Analytics API reports by project and project tag (beta, header `analytics-usage-cost-2026-08-24`), every page repeats the first page's `data_refreshed_at` timestamp, although results can change between pages.

The timestamp sits beside `data` in each response. Java and PHP call it `dataRefreshedAt`; C# and Go use `DataRefreshedAt` beside `Data`. It does reveal a refresh between two requests, so the useful comparison is the grouped report against the total (the same request with its group-by values left out). Differing timestamps mean that both requests should be sent again. If they match, unlabeled rows were counted and every page was read, send both again as well.